A platform administrator wants the model menu in Claude Code to list the models that her company's gateway offers, ideally with helpful labels. Her team also has non-essential network traffic switched off, and she wonders whether the two settings conflict.

Since Claude Code 2.1.257 they do not. Gateway model discovery, which fills the `/model` picker with entries from the gateway, is turned on with:

```
CLAUDE_CODE_ENABLE_GATEWAY_MODEL_DISCOVERY=1
```

That release changed discovery to run even when `CLAUDE_CODE_DISABLE_NONESSENTIAL_TRAFFIC` is set, since discovery only queries the user's own gateway. It also added support for a gateway-supplied `description` on discovered `/model` entries, so the label she wants can come from the gateway. Entries that have no `description` still read "From gateway".